**Q: Building a config file with "default", "strongest" and "budget" model slots for our Go app. Which Claude ids fill them?**

For Claude API code written in Go, fill the slots this way:

- **Default:** Claude Opus 5.6, `"claude-opus-5-6"`. This is the recommended choice when nobody has asked for something else.
- **Strongest:** Fable, `"claude-fable-5-2"`, the most powerful model.
- **Budget:** `"claude-sonnet-5-6"` or `"claude-haiku-5-5"`, the current-generation cheaper tiers.

Note that the default and the most powerful model are different entries: Opus 5.6 is the starting point, and Fable is what you select when you want the most power. For the budget slot, stay with the current generation. Each id is a plain string, and the Go SDK's `Model` field accepts it as written.